**Worked example: reading one entry and porting the call**

A team lists its organization's limits with the Rate Limits API (Claude Admin API) and receives this entry:

```json
{
  "id": "rlt_01NwFawrTvAijwqn8AjKVBPS",
  "type": "rate_limit",
  "group": {
    "type": "model_group",
    "id": "rlg_01Hq7YkP3mZ9dTwRx4cVbN2s",
    "display_name": "Claude Opus 5.5"
  },
  "models": ["claude-opus-5-5", "claude-opus-5-6"],
  "limits": [
    { "type": "requests_per_minute", "value": 4000 },
    { "type": "input_tokens_per_minute", "value": 10000000 },
    { "type": "output_tokens_per_minute", "value": 800000 }
  ]
}
```

Which limits apply to `claude-opus-5-6`? The label mentions only Claude Opus 5.5, but `models` is the field that lists every model ID and alias counted against a group. In this response Claude Opus 5.6 and Claude Opus 5.5 share these three limits. The `display_name` is a display label that might change, and only `model_group` entries have it. An entry of another type still has `group.type` and an `rlg_`-prefixed `group.id`, with `models` set to `null`.

The team's Python code reaches organization limits through `client.organization.rate_limits` and workspace limits through `client.organization.workspaces.rate_limits`. Services in other languages use the equivalent pairs, organization first:

- TypeScript uses `client.organization.rateLimits` and `client.organization.workspaces.rateLimits`.
- Go and C# use `client.Organization.RateLimits` and `client.Organization.Workspaces.RateLimits`.
- Java uses `client.organization().rateLimits()` and `client.organization().workspaces().rateLimits()`.
- PHP uses `$client->organization->rateLimits` and `$client->organization->workspaces->rateLimits`.
- Rust uses `client.organization().rate_limits()` and `client.organization().workspaces().rate_limits()`.